Teachers on a language-learning platform submit a class's worth of essays for feedback, and they want two things: a way to peek at one grader's work and a Cancel button. The grading is a workflow run in Claude Managed Agents (beta), the execution of a program that the agent wrote to run many agents, each in its own session thread.

Peeking needs nothing new. The client lists, reads, and streams a run's threads exactly as it does any child thread. When a grader calls a tool that the client handles, such as a rubric lookup, the client answers that call from the primary stream, which is the session's own event stream.

Cancel works differently. A run's threads are stopped by asking the agent to stop the run, so the button sends the agent that request. A run the agent stops ends with `result` `{"type": "stopped"}`.